To bring its own encryption key to an Enterprise Frontier Safeguards workspace (the feature is in beta), a Legacy Zero Data Retention (ZDR) organization on Claude Platform on AWS acts after the workspace has been created. It creates the key, registers it, and then attaches it, a step that can't be reversed. The attachment happens on the workspace's Data retention page (https://platform.claude.com/data-controls/retention), and checking the setup follows.